# Glossary: SPIRE terms that come up when federating with the Claude API

These terms apply to workloads that reach the Claude API through Workload Identity Federation using SPIRE, the reference implementation of the SPIFFE workload identity standard.

**JWT-SVID.** A signed JWT that SPIRE issues for a workload. Its default lifetime is 5 minutes, so it must be rotated continuously.

**spiffe-helper.** The sidecar utility that performs the rotation. Through the SPIRE Agent socket it obtains a JWT-SVID for a chosen audience, stores it in a file and renews it ahead of expiry.

**Registration entry.** The SPIRE record that maps runtime selectors to a SPIFFE ID. Each workload that calls the Claude API needs one. An existing entry can be reused by noting its ID, and an unregistered workload must be registered.

**`subject_prefix`.** The field of an Anthropic federation rule in which the workload's SPIFFE ID is used, for example `spiffe://prod.example.com/ns/inference/sa/worker`.

**Agent ID and node alias.** Two possible parents for an entry. An auto-generated agent ID such as `spiffe://prod.example.com/spire/agent/k8s_psat/prod-cluster/NODE_UID` belongs to one node, whose UID is printed by `kubectl get node <node-name> -o jsonpath='{.metadata.uid}'`. A node alias lets the entry match workloads on all nodes of the cluster.

**`domains`.** The OIDC Discovery Provider setting that fixes which host serves the discovery document and JWKS (the signing keys) that Anthropic retrieves. It must include the hostname in SPIRE Server's `jwt_issuer`, as in `domains = ["oidc-discovery.prod.example.com"]`.

**`server_api` and `workload_api`.** The provider's two ways to connect. The first uses SPIRE Server's privileged API socket, as in `address = "unix:///run/spire/sockets/private/api.sock"`. The second takes `socket_path` and `trust_domain` and gets the bundle from a SPIRE Agent's Workload API, which suits a provider that should not have Server API access or whose node cannot reach the Server.